A Claude Managed Agents session can receive files after it has been created. When an agent needs another file partway through its work, a Go program uploads the file and then hands its ID to the open session. The response carries an ID such as `"sesrsc_01ABC..."`, where the `sesrsc_` prefix marks a session resource. In the Anthropic Go SDK, the call that does the attaching sits in the beta namespace and is named `Sessions.Resources.Add`:

```go
// file came from client.Beta.Files.Upload
resource, err := client.Beta.Sessions.Resources.Add(ctx, session.ID, anthropic.BetaSessionResourceAddParams{
    BetaManagedAgentsFileResourceParams: anthropic.BetaManagedAgentsFileResourceParams{FileID: file.ID},
})
```